Moviegoers ask a cinema's chatbot for tonight's showtimes. The logs show Claude Opus 5.6 requesting the schedule, and the developer isn't sure who runs the function or how the answer gets back.

For client tools in the Messages API, your code does the work, in three steps:

1. Take `name`, `id` and `input` from the `tool_use` block, Claude's request for a call.
2. Run the tool with that name in your own code base.
3. Send a new request with two messages added: an `assistant` message holding the response's `content` unchanged, then a `user` message with one `tool_result` per `tool_use` block.

With the Python SDK, where `run_tool` is the cinema's own dispatcher and returns text:

```python
tool_results = [
    {
        "type": "tool_result",
        "tool_use_id": block.id,
        "content": run_tool(block.name, block.input),
    }
    for block in response.content
    if block.type == "tool_use"
]
messages.append({"role": "assistant", "content": response.content})
messages.append({"role": "user", "content": tool_results})
```

The extended `messages` list goes into the next `client.messages.create` call.